**Can I swap in our own review instructions for scan-plugins, and which git hosts will it fetch from?**

Yes, you can replace the instructions. In the scan-plugins action from anthropics/claude-plugins-community, the `policy-prompt` input defaults to the bundled `policy/prompt.md` and accepts a repo-local file instead, which should come from a trusted ref rather than from the change under review:

```yaml
with:
  policy-prompt: .github/policy/prompt.md
```

Hosts are governed by `allowed-hosts`, an SSRF (server-side request forgery) allowlist that limits where plugin sources are fetched from. Its default value is `github.com gitlab.com bitbucket.org`.